**Troubleshooting: an MCP notification arrives before the acknowledgment on stdio**

*Applies to:* Model Context Protocol (MCP), specification 2026-07-28, stdio transport.

**Symptom.** A client that already has a subscription `listen-1` opens a second one, `listen-2`, with a `subscriptions/listen` request. It waits for `notifications/subscriptions/acknowledged`, the server's confirmation that the subscription is established. The next message it reads is this one, and the client reports a protocol violation:

```json
{
  "jsonrpc": "2.0",
  "method": "notifications/prompts/list_changed",
  "params": {
    "_meta": {
      "io.modelcontextprotocol/subscriptionId": "listen-1"
    }
  }
}
```

**Cause.** The client is checking order across the whole channel. All subscriptions on stdio share a single channel, so the ordering rule is defined for each subscription ID separately. Messages from other subscriptions MAY be interleaved ahead of the acknowledgment.

**Diagnosis.** Read the value stored at `io.modelcontextprotocol/subscriptionId` inside `params._meta`.

- If it names another subscription, as `listen-1` does above, the server behaved correctly.
- If it names `listen-2` and no acknowledgment has come yet, the server is at fault. The acknowledgment MUST be the first message carrying that ID, and the server MUST NOT send any notification on a subscription it has not yet acknowledged.

**Related check.** The message shown is a `PromptListChangedNotification`, an optional notice that the server's list of prompts has changed. It is delivered on a `subscriptions/listen` stream only when the client requested it through the `promptsListChanged` filter field, so confirm that `listen-1` asked for it.

**Fix.** Track the acknowledged state per subscription ID instead of keeping one flag for the channel.